**Q: Halfway through a deploy my Claude Managed Agents session flips to idle. Did the agent give up on the tool call?**

Check the stop reason before concluding that. In Claude Managed Agents (beta, header `managed-agents-2026-04-01`), a `session.status_idle` event whose `event.stop_reason.type` is `"requires_action"` means a call is waiting on your client, so the turn is still in progress. With async tools, where your program runs a custom tool in the background and messages the agent meanwhile, your running deploy is such a call: it stays open until you send its result. A Python client should keep reading the stream in that case:

```python
case "session.status_idle":
    if event.stop_reason.type != "requires_action":
        break
```

Leaving the loop at `requires_action` would stop your program from reading the rest of the turn.